Step 5, "Concatenate Final Protocol," is the final assembly step of the clinical-trial-protocol skill, a Claude Code skill in Anthropic's anthropics/healthcare GitHub repository that drafts clinical trial protocols for medical devices or drugs. It is a simple concatenation step, and no content generation occurs in it. Every part of the protocol text was already written in Steps 2, 3 and 4, and Step 5 joins their output files in order:

```bash
cat waypoints/02_protocol_foundation.md waypoints/03_protocol_intervention.md waypoints/04_protocol_operations.md > waypoints/protocol_complete.md
```